The SDK Upgrade Guide is a reference file at `skills/general/references/sdk-upgrade-guide.md` in the partner-built Zoom plugin, which lives in Anthropic's knowledge-work-plugins GitHub repository. The Zoom plugin is a Claude plugin for planning, building and debugging Zoom integrations. The guide covers version policy and upgrade procedures for two products, the Zoom Meeting SDK and the Zoom Video SDK. For customers moving from an older version to the latest one, it points to a separate file, `sdk-upgrade-workflow.md`, which it describes as a changelog + RSS, version-by-version migration workflow.